A script that groups claude.ai conversations by author ran cleanly for months, then crashed while reading an email address. The administrator who maintains it recalls that an employee left the organization last week.

In the Compliance API's List chats endpoint, `GET /v1/compliance/apps/chats`, each chat's `user` field identifies the person who created it. Normally it is an object with two strings:

```json
"user": {
  "id": "user_xyz456",
  "email_address": "user@example.com"
}
```

The field can also be null. That happens when the API key is restricted to one organization and the creator is no longer a member of that organization. The administrator's key has that restriction, so the departed employee's chats now come back with no creator object. The script needs a null check on `user` before reading `id` or `email_address`, with such chats placed in a separate group.